After moving the sign-in service for a veterinary clinic's appointment tool, a developer updates the document that describes it and then hunts for a refresh button, because Claude still acts on the old details.

The tool's MCP server reaches Claude through an MCP tunnel in Claude Enterprise, and that document is OAuth metadata. Claude keeps a saved copy of the metadata, and you can't clear that copy. A change applies only when Claude reads the metadata again at a sign-in, so the developer has to wait for that read.

There is one exception. If the connector uses a Tunnel OAuth configuration, which an Owner sets, the saved copy doesn't affect the issuer and endpoints in that configuration. The wait concerns only what Claude takes from the metadata itself.